"Sampling walkthrough" is the second of 11 lessons in the Claude Academy course "Model Context Protocol: Advanced Topics", which covers the Model Context Protocol (MCP). Its listed duration is 15 minutes. The lesson belongs to the "Core MCP features" section, where it comes right after "Sampling" and just before "Log and progress notifications".